**`sandbox.bwrapPath` and `sandbox.socatPath` (Claude Code, Linux)**

`sandbox.bwrapPath` and `sandbox.socatPath` are managed settings that pick which `bwrap` and `socat` programs the Claude Code sandbox starts on Linux. They matter because of a breaking change in Claude Code 2.1.346 (December 11, 2026): the sandbox began starting your system's `bwrap` and `socat` even when other copies come first on `PATH`. Setting these two managed values selects different copies.